**Renamed files and missing links after a thread delete**

A hidden file with a new name, or a link to another file that didn't carry over, is expected among the files that a Cowork project keeps from a deleted thread. Normally a message from the app follows the deletion and says so. No such message comes when another program has one of the thread's files open and the delete fails once the files are already kept. This describes deletion through the thread's menu in the project, in Claude Desktop with the organization's own model provider and the project coordinator turned on.